# Meeting minutes: monthly review of Claude API spending

**Item 1: organization-level reporting.** The finance lead asked which interfaces cover oversight of the account. Engineering named the three that Claude Platform provides for administration and governance: the Admin API, the Usage and Cost Analytics API and the Compliance API.

**Item 2: the sales-coaching chat.** The chat relies on prompt caching, which cuts cost and processing time by reusing a prompt prefix cached from a recent request. It uses automatic caching: a single top-level `cache_control` field, with the breakpoint placed on the last cacheable block and advancing as the conversation grows. Misses rose this month. Action: run cache diagnostics, which compares a request with the previous one and reports where the prefix changed.

**Item 3: cache lifetime.** The default is 5 minutes, refreshed at no extra cost whenever the cached content is used. Sales staff often pause 20 minutes for a call, which exceeds it. The group discussed the 1-hour duration and noted that its cache write price is higher. Decision deferred until the diagnostics results are in.

**Item 4: retries after refusals.** A question was raised about paying twice when a refused request is retried on another model. Fallback credit covers this by billing the retry as if the conversation had been on that model from the start, so there is no second prompt-cache write charge.

**Item 5: request-level visibility.** Agreed to adopt OpenTelemetry, which traces Messages API requests, tool uses and Managed Agents sessions. SDK tracing gives spans from the Anthropic SDK in our application for each request sent and each tool its tool runner runs. API tracing sends spans from the Claude API to our observability platform for each model request and tool use it runs.